A hobbyist is assembling, by hand, the link that opens the browser sign-in for his home-built Model Context Protocol (MCP) client. The protected server he wants to reach over HTTP lives at `https://mcp.example.com`, and he is not sure how that address should look inside the link.

It goes in the `resource` parameter, from Resource Indicators for OAuth 2.0 (RFC 8707), which tells the authorization server which MCP server the token is for. Under the MCP authorization specification (version 2026-07-28), the authorization request for this server includes the address in percent-encoded form:

```
&resource=https%3A%2F%2Fmcp.example.com
```

The colon becomes `%3A` and each slash becomes `%2F`. The value is the server's canonical URI, with the scheme included and no trailing slash. His client MUST also include `resource` in the token request that follows, whether or not the authorization server supports the parameter.